**The system message that clears itself**

A system message that clears itself is the form to use in the Claude API for a reminder that should apply to one turn only. It suits models with preserved thinking because an ordinary `role: "system"` message must stay in place: deleting it later makes the thinking after it invalid. A different case has a different answer. When the user types something during a tool loop, while Claude is calling tools and receiving results, those words are added to the user message.